A session that was working a moment ago can refuse its next turn in Claude Managed Agents (beta) after the workspace narrows its permitted geos. Creating new sessions from the same agent is blocked as well. The cause is the agent's `inference_geo` pin, which the API compares with the workspace's `allowed_inference_geos` list on each turn, at session creation and at the time the pin is set. Earlier approval doesn't carry forward; the repeated validation exists because compliance and data residency in workspaces rest on it.